A moving company's booking agent on Claude Opus 5.6 looks up truck availability with a tool. A dispatcher then approves a discount, and the app adds a bare line, "15% off approved", right after the tool results. Sometimes the next quote shows full price, as though the line had never been sent.

This matches a known behavior of Claude Opus 5.6 on the Claude API: the model might ignore a decision or handoff note that comes after tool results unless the note starts with a line that introduces it.

The fix is in the wording. The app opens the note with an introductory line and then states the decision:

```text
Decision from the dispatcher handling this booking:
A 15% discount is approved for this move.
```

A handoff note from a previous shift, placed after tool results, needs the same kind of opening line on Claude Opus 5.6.